Before an AI usage policy is adopted, several things typically happen: the GC or managing partner, IT/security and HR (for enforcement and training sections) review it, the board or executive committee approves it if required, training materials and an announcement are drafted, an effective date is set, and a review cadence, typically annual, is calendared. After adoption it joins `## AI policy commitments` in the team's practice profile. The policy-starter skill in Anthropic's ai-governance-legal plugin lists such steps at the end of its draft as the adoption checklist, taken from the profile's governance team and escalation section instead of being invented.